**Q: When the Claude API turns my request into a prompt, in what sequence do the pieces land? I'm trying to work out what counts as "before" what for caching.**

The render order is `tools` -> `system` -> `messages`. Prompt caching is a prefix match on that rendered prompt, so "before" always refers to this sequence.

Two practical results follow. A `cache_control` breakpoint on the last system block has the tool definitions in front of it, so it caches tools and system together. And a change early in the sequence reaches everything later: swapping a tool invalidates breakpoints in `system` and `messages`, while editing `system` invalidates breakpoints in `messages`. Appending a new turn at the end of `messages` leaves the earlier prefix untouched.